Getting modernization results into version control is a manual step: the user has to commit `analysis/` and `modernized/` personally. That is because no command in Anthropic's Code Modernization plugin for Claude Code makes a commit to the user's repository. A reviewable diff is still available for an uplift (the goal the plugin lists alongside transform and reimagine), since the uplift's working copy is given a local history of its own.